**Our sync script sends 40 new plugins to a Claude Tag Bundle and gets 503. A teammate says to send them ten at a time. Is that safe?**

Splitting the work is right, but send cumulative lists. In the Claude Tag API (beta, Claude Enterprise organizations only), each plugins request replaces the Bundle's plugin list, so every request must contain the current list plus a few more plugins. A request with only the next ten would replace what's already there.

Before resending anything after a `503` on a Bundle's plugins or repositories, read the list again to see what was stored. Retry only if you still need the change, use exponential backoff, and cap the attempts, because some causes last.